A developer who wants a reference implementation to work from, together with a schema, can find both for two Claude Platform tools. One of them operates through a set of commands, and that is the Text Editor tool. The other carries security considerations that deserve attention before deployment, and that is the Bash tool.